**Version history of `AWS default-chain credential resolve timed out`**

`AWS default-chain credential resolve timed out` has changed across Claude Code versions. Before v2.1.207, a stalled AWS credential chain produced no failure at all, and the request waited indefinitely. Before v2.1.267, the message read:

```text
API Error: AWS default-chain credential resolve timed out
```

From v2.1.267, the same text appears as the detail after `API Error: Could not load AWS credentials ·`, followed by advice to check or refresh your AWS credentials and try again.